Someone using Claude Opus 4.6, Claude Sonnet 4.6 or Claude Mythos Preview can request the highest effort level, `max`, but cannot use `xhigh`, the level designed for long-horizon work. Having both top levels of Claude Platform's effort parameter available requires a Claude 4.7 or later model. Apart from those later models and the three named here, no model offers `max`.